**Q: I assumed Claude's fast mode would make the first word of a reply show up sooner. It's a latency feature, right?**

Only in one sense. Two measurements matter here: time to first token (TTFT), the wait before any output arrives, and output tokens per second (OTPS), the rate at which text is generated. Fast mode on Claude Platform improves OTPS, by up to 2.5x over standard speed on supported models such as Claude Opus 5.5. Its speed benefit doesn't extend to TTFT, so don't adopt it to shorten the initial pause.

Fast mode works with streaming messages, and streaming is where the gain is easiest to see, since the text visibly arrives at a quicker rate once generation is under way.